Subagent orchestration is the delegation of work from Claude to specialized subagents, and Claude's latest models do it natively (current models include Claude 4.6 and later and Claude Haiku 4.5). They recognize when a task would benefit from delegation and act on it proactively, with no explicit instruction required. To take advantage of it, have well-defined subagent tools available, describe them in the tool definitions, and let Claude orchestrate naturally while you watch for overuse.